**Bedrock. Custom retry after a refusal. Which beta gets me the cache credit?**

Send either `fallback-credit-2026-07-01` or `fallback-credit-2026-06-01`. Those are the two beta headers for fallback credit on Amazon Bedrock, and the same pair applies to Amazon Bedrock (bedrock-runtime) and to Claude Models on Google Cloud (Google managed).

Fallback credit is a Messages API beta for select Claude models. A refused request returns a `fallback_credit_token`; when your retry on another model includes it, the portion that the first model read from its prompt cache is billed at the cache read price instead of the write price. On these three platforms there are no workspaces, so the token is bound to your caller identity.